Variance decomposition in the financial-statements skill of Anthropic's finance plugin splits a total variance into drivers, several of which have specific definitions. The volume effect is the change in volume at prior period rates. The rate/price effect is the change in rate or price at current period volume. The mix effect is a shift in composition between items that have different rates or margins. The timing effect covers items shifting between periods, which the skill says is not a true change in run rate.